**Q: I'm pretty new to all this. I made something in Claude and I'd love to send a friend a link to it. What does Vercel's deploy skill actually do for someone like me?**

The Deploy to Vercel skill, which Vercel shipped for Claude Code and Claude Desktop, takes you from work sitting in Claude to saying "I want this on the web" and instantly getting back a shareable link. You can claim that deployment into your own Vercel account later. Andrew Qu, Vercel's Chief of Software, described the problem it addresses: before the skill, with any deployment provider, people got from an idea to a prototype or design very quickly, then spent a lot of time downloading a zip, signing up for a new account and figuring out how to deploy.